A plugin skill in Claude Cowork, such as `/pipeline-review` from the Sales plugin, is a starting point that a user customizes in conversation:

```
Make what we've done in this task so far into a skill, or edit the /pipeline-review skill with my feedback.
```

After a renewal risk audit, the customized skill carries the team's scoring rubric, usage thresholds, and save-play library. Sharing it lets every CSM (customer success manager) and AE (account executive) in the segment run the same audit.